When someone using the TRES Finance plugin in Claude Code types "change strategy to LIFO" or "calculate cost basis", the skill meant to respond is tres-cost-basis. The same applies to questions about tax or inventory lots, COGS, gains and losses (realized or unrealized), impairment, reevaluation, spec-ID rules or fiat value overrides. Asking about financial issues like missing fiat or a negative balance, or more generally about how crypto assets are costed, is also intended to bring in this skill.